**Will last quarter's history disappear?**

Before a planned two-week shutdown of activity recording, a developer at a podcast hosting service starts writing a rushed backup script. She assumes that switching recording off wipes everything collected so far.

It doesn't. The Activity Feed, the Compliance API's record of organization-wide activity events, keeps its earlier events when the Compliance API is turned off. Nothing already recorded is deleted by the change.

The loss is in the other direction. New activity isn't recorded for as long as the Compliance API stays off. When an admin turns it on again, recording resumes from that moment, and the two weeks in between can't be recovered.

For her report, that means last quarter's events remain in the feed, events after the restart appear as usual, and the shutdown dates should be marked as a permanent gap.